**Which headers a thin API wrapper should allow**

Priya is writing a small client library for her university research group. One function uploads a folder of lab-report instructions to Claude, and she needs to decide which extra request headers its signature should expose and whether to mark them as required.

The function calls the Claude API's Create Skill endpoint, `POST /v1/skills`, which creates a Skill from uploaded files that include a SKILL.md. The endpoint lists two header parameters, `anthropic-version` and `anthropic-workspace-id`. Both are strings and both are optional, so Priya makes each one an optional argument. The example request to `api.anthropic.com` sends `anthropic-version: 2026-10-21` and leaves out the workspace header, while the example for Claude Platform on AWS sends both, including `anthropic-workspace-id: $ANTHROPIC_AWS_WORKSPACE_ID`.